**`claude doctor` and leftover sandbox mask files**

`claude doctor` is the first command to run when Claude Code's sandbox mask files remain after a sandboxed command has ended. Sandbox mask files are the empty, read-only placeholder files that can appear on Linux and WSL2 at denied paths during a sandboxed command. Run it in the folder where the session started:

```bash
claude doctor
```

After that, remove the leftover mask files.